Before a billing spreadsheet can price cached input, it needs a per-model column. The multiplier on base input price is 0.025 for the Fable and Mythos models in versions 5.1 and 5.2, 0.05 for the Opus and Sonnet models in versions 5.5 and 5.6, and 0.10 as the standard rate. On Claude Sonnet 5.6, for instance, 5% of $2 gives $0.10 per million tokens. These multipliers are Claude Platform's prompt cache read rates.